The `attribution` setting customizes what Claude Code adds to git commits and pull requests. By default, a commit receives a git trailer such as `Co-Authored-By`, while a pull request description receives plain text. As an object, the setting has three sub-keys that you set separately: the strings `commit` and `pr`, and the Boolean `sessionUrl`. Any settings file can hold it. While `attribution` is unset, Claude Code applies its standard attribution.